A large retailer on the Claude Enterprise plan wants a pilot: only its data team should be able to call on Claude in Slack for now. So far the organizer has simply asked everyone else not to use it, which isn't working.

Role-based access in Claude Tag enforces the limit. Claude Tag is the beta Slack integration for the Team and Enterprise plans, and restricting it by role is available on Enterprise. Two steps are needed. In **Organization settings > Claude Tag**, set Member Access to "Only members whose role allows it". Then grant the "Claude Tag in Slack" capability to a custom role, here the one held by the data team. The Member Access setting covers channel mentions of @Claude as well as direct messages, so the restriction applies in both places.